One `user`-role message in a local session transcript was usually written by nobody. The Claude Compliance API (Claude Enterprise organizations only) withholds the system prompt of any session on a user's machine and inserts a placeholder where it would be, normally a single time. A session without available content gets none. The placeholder's text reads `[system prompt content not shown]`, its block has `truncated: true`, and the message has `model: null`. Code can recognize it by `provenance: {"type": "synthetic_marker"}`.